# Design note: long conversations that change as they run

**Context.** Our TypeScript service holds long conversations with Claude through the Anthropic TypeScript SDK. It has to add system content partway through, change its tools, and report token use. This note records which SDK release supplied each piece.

**Changing system content.** Mid-conversation system blocks were added in 0.100.0 (2026-05-28). Client support for `system.message` streaming events was a separate addition, in 0.106.0 (2026-06-24).

**Changing tools.** Blocks for tool addition and removal, plus `tool_change` events, shipped in 0.115.0 (2026-07-24). The next release, 0.116.0 (2026-08-07), added the `mid-conversation-tool-changes-2026-07-01` beta. We treat anything that depends on that value as beta functionality.

**Reaching the context window.** A stop reason is the value that reports why a response ended. Version 0.114.0 (2026-07-23) added `model_context_window_exceeded`, and our handler gives it a branch of its own.

**Observing tokens and caching.** Three additions serve this need:

- `usage.output_tokens_details`, from 0.100.0.
- The thinking-token-count beta, from 0.98.0 (2026-05-21), which puts estimated tokens in thinking block deltas when streaming. Because the figures are estimates, our dashboard labels them as such.
- Cache diagnostics, added as a beta in 0.96.0 (2026-05-13) and made generally available in 0.129.0 (2026-09-28).

**Decision.** The minimum SDK version for this design is 0.116.0, because the mid-conversation tool changes beta is the newest requirement. Moving to the generally available form of cache diagnostics would raise the minimum to 0.129.0.